To turn a Model Context Protocol (MCP) request into one that can be polled and fetched later, SEP-1686 (the Tasks proposal created on 2025-10-20) has the sender add metadata to the request itself. The sender supplies a `taskId`, and optionally a `keepAlive` value stating how long it wants results retained once the task completes. Both go inside the request's `params._meta`, under the key `modelcontextprotocol.io/task`:

```json
"_meta": {
  "modelcontextprotocol.io/task": {
    "taskId": "786512e2-9e0d-44bd-8f29-789f320fe840",
    "keepAlive": 60000
  }
}
```

This shape belongs to the experimental design recorded for the `2025-11-25` specification; the draft specification moves tasks into the `io.modelcontextprotocol/tasks` extension.